**I'm new to our IT team and keep seeing "Claude Desktop on third-party (3P)" in release notes. I assumed it meant a Claude app built by some outside company. Is that what it is?**

No, the name describes where the model's inference goes. Claude Desktop on third-party (3P) is the version of Claude Desktop that sends model inference through a provider the organization configures. It is meant for organizations that route Claude Desktop through their own inference provider. When a release note names it, the change applies to that setup. One example is the Claude changelog entry of Dec 10, 2026, which announced SharePoint list and HTML page, OneNote, and sharing link support for the built-in Microsoft 365 connector in Claude Desktop on third-party (3P).